**Q: When I open a flagged message through the API, can I tell why I'm allowed to see it and who sent it?**

Two fields of the Get Review Item response (beta Compliance API of the Claude API) cover that. The example response shows them as:

```json
"actor": {
  "email_address": "email_address",
  "type": "user_actor",
  "user_id": "user_id"
},
"read_reason": {
  "type": "safeguards_review"
}
```

`safeguards_review` means Anthropic flagged the item for your organization to review. A `user_actor` attributes the message to a user; its `email_address` is set only for a current member of an organization that the API key can read. `actor` can also be `api_actor`, `service_account_actor` or `federated_actor`, or null when no sender was recorded. Accept unknown types in both fields.